**Letting Claude reach your services from Slack**

For Claude to reach an organization's own services while it works in Slack, those services have to let it in. A team that keeps an allowlist (a list of permitted traffic) in front of its data warehouse, for instance, needs to know what to add before Claude can connect. Claude Tag, which runs on Team and Enterprise plans, specifies these entries in its network requirements. The allowlisting is done by the organization's services, and its purpose is to make them reachable by Claude.